**A 400 error from an inference profile prefix in Claude Code on Amazon Bedrock**

One cause of a 400 error is a region prefix, such as `global.` or `eu.`, for which your account has no inference profiles enabled. Claude Code can send such an ID because, in one situation, it uses the preferred prefix with no availability check beforehand. That situation arises when it can't list the account's inference profiles, meaning that profile discovery is unavailable.